Following the creation and status of a dynamic workflow run's threads in Claude Managed Agents (beta) is possible from the primary thread alone. Each run thread's `session.thread_created` and `session.thread_status_*` events are copied there, though its message events are not, and its thread webhooks are sent too. The risk is mistaking a run thread's status change for one belonging to the primary thread. The field that tells them apart is `session_thread_id`.